**Can malformed arguments reach `run`?**

The answer depends on how the tool was defined for the Claude SDK's beta Tool Runner. Input that violates the schema is stopped before execution when the tool comes from a typed Python function under `@beta_tool` or from a Zod schema in TypeScript's `betaZodTool`. No such barrier exists in PHP's `BetaRunnableTool` or TypeScript's `betaTool()`, where `run` receives the parsed value as it is. A developer using either of those has two options: write the check in `run`, or skip unbuffered input streaming by leaving `eager_input_streaming` unset on the tool.